Empty output from the fingerprint command, or a fingerprint that an Owner can't locate under **Certificates**, matters when it comes from an install that has ever connected to a Claude Enterprise MCP tunnel. So does a lost certificate authority (CA) or a failed or unfinished replacement, if some proxy (added hosts count) might still present the old server certificate. The command can miss a CA a proxy uses, so in these situations the leak check's expected-CA list needs the old CA fingerprint from your records.